**Q: I assumed RAG was basically free to adopt: cut the file into pieces, send them to Claude, done. Is there more to it?**

There is more. The chunking approach in Retrieval Augmented Generation (RAG) breaks a document into smaller pieces, called chunks, and sends Claude only the relevant ones, and that brings work you don't have when you paste a whole document into a prompt.

First, you need a preprocessing step that splits the documents. Second, you need a search mechanism, because something has to find which chunks count as relevant to each user question. Third, cutting the file is itself a design decision: there are many ways to chunk text, and you have to decide which approach is best. Even with all of that in place, the chunks you include might not contain all the context Claude needs.